**Comparing the three triggers for Claude Code routines**

Every routine in Claude Code shares one design: a prompt, a repo and connectors are configured once. The three kinds differ in what starts the run. This comparison describes the research preview as of April 14, 2026.

| Kind | What starts it | What characterizes it |
|---|---|---|
| Scheduled | A cadence | The cadence is hourly, nightly or weekly. |
| API | An API call | A POSTed message returns a session URL. |
| Webhook | A GitHub repository event | Claude creates a new session for each PR matching the user's filters. |

Scheduled routines depend only on time. The user supplies a prompt and a cadence, and Claude Code follows that schedule. Tasks made with `/schedule` in the CLI became scheduled routines at launch.

API routines wait for another system to call. Each routine has its own endpoint and auth token, so Claude Code can be wired into alerting, deploy hooks, internal tools, or anywhere else an HTTP request can be made.

Webhook routines start with GitHub. A routine is subscribed to repository events and kicks off automatically. Claude opens one session per PR and continues to feed that PR's updates into the session, which lets it address follow-ups such as comments and CI failures. Anthropic said at launch that it planned to expand webhook-based routines to more event sources in the future.

All three automate Claude Code itself. A developer who is instead building cloud-hosted agents on the Claude Platform can use scheduled deployments in Claude Managed Agents, which give those agents the same run-on-a-schedule behavior.